**Q: What should my Zoom API wrapper do when a call succeeds but there's no body to parse?**

Skip the JSON parsing and return an empty value. The authentication-flows guide in the partner-built Zoom plugin, in Anthropic's knowledge-work-plugins repository, notes that some Zoom REST API endpoints return 204 No Content. The `request` method of its `ZoomS2SAuth` token manager class handles this in both languages. Node.js checks the status code and returns `null`:

```javascript
// Some endpoints return 204 No Content
if (response.status === 204) return null;
return response.json();
```

The Python version checks whether the response has any content and returns `None` when it doesn't:

```python
return response.json() if response.content else None
```